**How to harden a self-hosted Claude Managed Agents sandbox**

These steps apply to self-hosted sandboxes for Claude Managed Agents (beta, header `managed-agents-2026-04-01`), where a worker process that you operate polls for work and runs the agent's tools in your infrastructure.

1. **Tighten the runtime.** Drop unnecessary Linux capabilities, run as a non-root user, and use a read-only root filesystem. No check on Anthropic's side will catch a gap here, because Anthropic does not inspect or verify your sandbox image.

2. **Shrink what a tool can touch.** A tool in the sandbox gets whatever permissions your process has. Give the process user least privilege, and mount only the directories that the tools need. Those two choices limit the blast radius, meaning the damage one bad tool execution can do.

3. **Limit outbound traffic.** List the endpoints your tools require, then write VPC and firewall rules that allow only those. Your rules determine the sandbox's network access, and with egress left open, a compromised tool call can reach any external host it chooses.

4. **Put the service key in a secrets manager.** The environment service key, `ANTHROPIC_ENVIRONMENT_KEY`, authorizes two actions: polling your environment's work queue and submitting results back to sessions. It should not be written into environment files or baked into sandbox images. A worker that uses Managed Agents through a cloud platform authenticates with that platform's credentials instead of this key.

5. **Be ready to rotate.** When you suspect the key has been exposed, rotate it immediately by revoking it and generating a replacement. Revocation is validated on every request, so it takes effect on the worker's next call.